When a Claude app sorts reviews into spam and not spam, its eval should produce five numbers. Overall accuracy is one. Precision and recall describe performance on the positives: how many flagged reviews were spam, and how much spam was caught. Specificity covers the negatives, measuring how many clean reviews were left alone, and the false-positive rate counts how often a clean review was flagged. The four that accompany accuracy come from the confusion matrix, the natural metric family for classification.